Logistic regression is the method that the clinical-trial-protocol skill in Anthropic's anthropics/healthcare repository assigns to a binary primary efficacy endpoint. The model is written as:

`logit(P[success]) = Intercept + Treatment + [Covariates]`

The protocol reports the odds ratio with its 95% confidence interval, a Wald or likelihood ratio p-value, the risk difference and the relative risk. As an alternative, the skill names the chi-square test, or Fisher's exact test if counts are below 5.